**Q: Is there a client-side option to get past `the server offers no sign-in form this sender can use`? Self-hosted Claude Managed Agents, and I'd rather not bother the mail admins.**

You'll need them for this one, since the change belongs on the mail server. Ask them to turn on `PLAIN` or `LOGIN` sign-in. Either one is enough. The message says that the mail server currently offers no sign-in form that the Managed Agents server can use when it sends email.

Don't confuse it with `the server answered 535`, where the fix is `mail.username` or the password. After the admins enable `PLAIN` or `LOGIN`, restart the Managed Agents server. The `check-mail` command shows mail errors too, so you can run it to see whether this message still appears.